**How long does my app get to answer once Claude's script pauses on one of my tools? The paused response has an `expires_at`, so is that the limit?**

No. With programmatic tool calling on the Claude API (code execution tool `code_execution_20260120` or later), Claude's code gives up waiting for a tool result after about 4 minutes. The `expires_at` timestamp in the paused response lands later than that timeout, so an app that aims for it will answer too late. Send each result as soon as you have it. If a tool, such as a heavy reporting query, comes close to the 4-minute mark, consider making its implementation faster. The reply to pending programmatic calls must contain only `tool_result` blocks, with no accompanying text blocks.